**Q: From a hook script, how do I find the process ID of the Claude Code instance that launched me?**

Read `CLAUDE_PID`. Starting with v2.1.214, Claude Code sets this variable to its own process ID in the subprocesses it spawns, namely Bash tool commands, PowerShell tool commands, and hook commands. Your script can use it to identify the parent Claude Code process or to signal it on purpose.

```bash
echo "Parent Claude Code process: $CLAUDE_PID"
```

Claude Code relies on the variable as well. On Linux, the Bash tool's shell integration uses `CLAUDE_PID` to refuse a `pkill` pattern that would match the Claude Code process itself. If a broad `pkill` command gets rejected in a Linux session, that safeguard may be the reason.